Six months after setup, deputy general counsel Kwame notices that his team now routinely accepts terms its written positions reject. He wonders whether the contract tool is stuck with the answers he gave on day one.

It isn't. In the Commercial Counsel plugin from Anthropic's claude-for-legal repository, the practice profile (the document describing the team's positions) improves with use. Skills say when an output used a default that should be tuned. The `playbook-monitor` agent proposes updates when practice diverges from the playbook, specifically when a clause has been overridden 5+ times in a rolling 12-month window. Kwame can step through pending proposals with `/commercial-legal:review-proposals`.

He can also make changes himself in three ways: re-run setup, tell a skill to record a new position, or edit the file directly at `~/.claude/plugins/config/claude-for-legal/commercial-legal/CLAUDE.md`.